Compliance API query parameter names on Claude Platform follow three conventions. Range filters, which bound a value from above or below, use dot notation, as in `created_at.gte`. Array filters end in a `[]` suffix, as in `activity_types[]`. Pagination uses `after_id`, `before_id`, or `page`, and which of them applies depends on the endpoint. The Safety Cases API is the exception to the first convention: it writes range filters with brackets, for example `updated_at[gte]`.